**Auto-compaction and invoked skills**

Auto-compaction in Claude Code summarizes the conversation to free context, and it carries invoked skills forward within a token budget. After the summary, Claude Code re-attaches the most recent invocation of each skill, keeping the first 5,000 tokens of each. All re-attached skills share a combined budget of 25,000 tokens. The budget is filled starting from the most recently invoked skill, so in a session where many skills were invoked, older ones can be dropped entirely after compaction.